"Can Claude reach Datadog from this channel?" is a question a Claude Tag admin answers without tracing inheritance by hand. What a Slack channel can reach is the combination of three sets of access bundles: its own, its workspace's and those on the `Slack` root. That combination is already worked out on the channel's page, in the Claude's access table, with a label for where each entry came from. Connectors that belong to individual members don't show there, because the table describes shared work in the channel.